**Signing a member out of Claude without removing them**

An administrator who wants a person logged out of Claude everywhere, but still listed as a member of the organization, needs only that person's User ID. The ID is a string, and it fills the one path parameter, `user_id`, in this request:

```
POST /v1/organizations/users/{user_id}/sign_out
```

That route is the Claude API's Sign Out User endpoint. It is a beta feature for Claude Enterprise organizations and requires `admin-user-sign-out-2026-10-08` in the `anthropic-beta` header.